Nkechi is an accountant on Windows who wants Claude Code to work with spreadsheet exports stored on her firm's shared server. She has been copying the files to her desktop each morning, because Claude Code won't accept the server folder's address.

Claude Code refuses UNC shares such as `\\server\share` as working directories, but a mapped drive letter doesn't count as a network path. She maps the share to a letter and passes that drive when Claude Code starts. In PowerShell:

```powershell
net use Z: \\server\share
claude --add-dir Z:\
```

The timing matters. The drive belongs on the launch command with `--add-dir`, because a drive letter added mid-session does not yet carry remote-read trust. If a session is already open, Nkechi starts a new one with the command above.